Because the beta IP allowlist leaves a blocked user's cloud scheduled tasks starting runs, Claude Enterprise organizations stop them by other means. For an individual, either take away each custom role granting the scheduled tasks permission or remove the person from the organization. For all members at once, with the exception that Claude in Slack's scheduled tasks may continue, an owner opens **Organization settings** in claude.ai, goes to the Capabilities settings page, finds **Remote sessions**, and switches off **Scheduled tasks**.